**I just installed Legal Builder Hub and haven't configured anything. I assume I can use `/legal-builder-hub:customize` to build my profile from scratch, right?**

That won't work, because `customize` exists to adjust a profile you already have. The skill, from Anthropic's claude-for-legal repository, instructs Claude to begin by reading two files: the plugin config and the shared company profile one directory above it.

```
~/.claude/plugins/config/claude-for-legal/legal-builder-hub/CLAUDE.md
~/.claude/plugins/config/claude-for-legal/company-profile.md
```

If the plugin config doesn't exist, or still has `[PLACEHOLDER]` values in it, the skill has Claude tell you that setup hasn't been run and send you to `/legal-builder-hub:cold-start-interview` first. Once that interview has produced a real profile, `customize` can change individual settings in it.